An insurance-quote comparison app has a loop that waits until the session goes quiet and asks for input, then handles pending lookups. With one agent it worked. In bulk jobs, lookups now sit unanswered for a long time.

The cause is how Claude Managed Agents (beta) reports status during a workflow run, the many-thread job an agent starts under dynamic workflows. If one thread is waiting on your client while other threads of the run keep working, the session remains `running` and emits no `session.status_idle`. The `requires_action` idle that the loop depends on doesn't come until no thread is working.

Switch the trigger to the tool-use event. When `agent.tool_use`, `agent.mcp_tool_use` or `agent.custom_tool_use` appears on the primary stream and needs something from your client, handle it immediately, answering with the `tool_use_id` or `custom_tool_use_id`.